**Client-side trimming versus letting the API reduce context**

When your own code deletes an early message from a Claude Sonnet 5.6 conversation, the thinking blocks after it fail the prefix check, because the content you send ahead of them differs from what was recorded. When the reduction affects only what Claude reads, your sent content is intact and nothing fails. Two Claude API features work in that second way: context editing and compaction at a token threshold. Don't assume the same of on-demand compaction, which sets separate conditions for kept thinking.